**API access without a stored long-lived credential**

An admin who wants Claude to reach company APIs, but would rather not hand over a lasting secret for those systems, can rely on token exchange instead. Nothing long-lived is stored in Claude under this arrangement: Claude gets an access token from your OAuth 2.0 server in return for an identity token, and each access token is held no longer than its expiry. The holder is Agent Proxy, and the arrangement is Claude Tag's authorization server connection.